A developer whose Model Context Protocol (MCP) client already shows a consent dialog before one-click local server installs has not removed every risk. A user can override the warning, and an obfuscated command can pass as legitimate. Sandboxing and signatures are the further security layers recommended on top of the required dialog to address such remaining risks. The recommendation appears in SEP-1024, "MCP Client Security Requirements for Local Server Installation," created 2025-07-22, a Final proposal that does not reflect protocol changes made after finalization.